Someone holding only `roles/claude.viewer` tries to upload a document to Claude Models on Google Cloud (Anthropic managed) with `POST /v1/files` and gets an HTTP 403 error. Removing a file with `DELETE /v1/files/{file_id}` would fail the same way. The missing IAM permissions are `files.create` for the upload and `files.delete` for the removal. Two predefined roles supply them: `roles/claude.user` and `roles/claude.admin`.